**Troubleshooting entry: inputs and return values of TypeScript runner tools**

These cases apply to tools written for the tool runner, the beta feature in Anthropic's TypeScript SDK that runs Claude's tool calls automatically.

*Symptom: `run` received a value that the JSON Schema should have excluded.*
Check which helper defined the tool. `betaTool()`, imported from `@anthropic-ai/sdk/helpers/beta/json-schema`, accepts `name`, `description`, a JSON Schema `inputSchema` and a `run` function, but it performs no runtime validation of the input that Claude generates. One fix is to test the values inside `run`:

```typescript
import { betaTool } from "@anthropic-ai/sdk/helpers/beta/json-schema";

const milesToKmTool = betaTool({
  name: "miles_to_km",
  description: "Convert miles to kilometres",
  inputSchema: {
    type: "object",
    properties: { miles: { type: "number", description: "Distance in miles" } },
    required: ["miles"]
  },
  run: async (input) => {
    if (typeof input.miles !== "number") {
      return "miles must be a number";
    }
    return String(input.miles * 1.609);
  }
});
```

The other fix is to redefine the tool with `betaZodTool()`, which brings Zod validation. That helper is the recommended one of the two, and it needs Zod 3.25.0 or higher. `betaTool()` exists for definitions that do without Zod.

*Symptom: the tool's logic produces an object or a number.*
Structured data must be turned into a string before it is returned. Use `String(...)` for a number, as above, or `JSON.stringify(...)` for an object. The returned string ends up as a single text content block.

*Symptom: the result is a picture or a file, and a string seems the wrong container.*
Strings are not the only result form. Depending on the SDK's tool signature, a tool can return content blocks, which may be text, image or document blocks. Multimodal results use that route.